An events coordinator runs a virtual trade fair in the browser. Some attendees report WebRTC errors, and in the largest room the page slows down as more faces appear. She passes both reports to the developer who built the fair on the Zoom Video SDK.

The developer finds both cases among the web-specific issues in the Video SDK troubleshooting reference of the Zoom plugin for Claude, a partner-built plugin in the anthropics/knowledge-work-plugins repository. WebRTC issues may come from browser incompatibility, and the solution is to check browser support, so he asks which browsers the affected attendees used. Performance issues may come from too many video streams, and the solution is to reduce participants or resolution. For the large room, that leaves two options: admit fewer people, or keep the group and lower the video resolution.